**Annotated change request: terminal login with Microsoft Entra ID for self-hosted Claude Managed Agents**

*Goal:* let developers sign in from a terminal and use the `ant` CLI as themselves against our self-hosted Claude Managed Agents server. Entra ID is already listed as an issuer entry under `auth.issuers` in the settings file.

**Change 1: a new application in Entra ID**

| Setting | Value | Note |
| --- | --- | --- |
| Application type | Native ("public") | Required for terminal login |
| Client secret | None | The application must not have one |
| Grant | Authorization code with PKCE | |
| Redirect URI | `http://localhost/callback` | Entra ID uses this one, not the standard `http://127.0.0.1/callback` |

**Change 2: two fields in the issuer entry**

The values below are samples, to be replaced with those from our provider:

```yaml
login_client_id: 0oa1b2c3d4e5f6g7h8i9
login_scopes: [openid, cma-server.access, offline_access]
```

- `login_client_id` identifies the application from change 1.
- `login_scopes` has to hold whichever scopes the provider needs in order to issue a token with an `aud` claim that appears in this entry's `audiences` list.
- `offline_access` is optional. With it, the `ant` CLI renews the token. Without it, a developer whose token has expired runs `cma-server-admin login` again.

**Change 3: restart**

Restart the servers after saving the settings file.

**Message to developers**

Because of the Entra ID redirect URI, everyone adds `-listen localhost:0` when running `./cma-server-admin login https://cma.example.com`.